# Scheduled task skipped a step

**Scheduled task skipped a step** is what a scheduled run in the Claude tab of Claude Desktop on third-party (3P) reports after approval prompts were declined for lack of an answer. On reaching a prompt, the run waits and the app notifies the user. After two hours without an answer, the app declines that prompt and declines each later prompt in the same run at once. The run carries on without those steps. For as long as a prompt is waiting, it delays the task's next scheduled run.